A weekend has been set aside for writing a small gallery page. The developer's Claude-powered comic-strip tool takes a character sketch and returns panel layouts, and she assumes that her eval script must draw all of this for reviewers itself.

With the `/claude-api hillclimb` workflow she can skip the gallery. The full report viewer has prebuilt slots in its Transcripts tab, and the runner (the script that executes the eval cases) just fills them, with no rendering code:

- **Input artifacts:** `attachments` on the `results.jsonl` row, shown above the first user turn.
- **Output artifacts:** `attachments` on the trace turn that produced them, shown below that turn.
- **Rich content in response text:** fenced `html`, `svg` or `json` blocks in an assistant turn get a "> Render" toggle automatically, unless that turn has `attachments`.

The slots belong to the full viewer only. The lite report renders none of them and links each trace file instead.